Building a formatted workbook from scratch, reading or analyzing data, editing a file without losing its formulas, doing analysis and visualization inside a spreadsheet, and recalculating formulas are five distinct spreadsheet jobs. In the Excel demo agent of Anthropic's claude-agent-sdk-demos repository on GitHub, a single skill is described as covering all five for formats that include .csv, .tsv, .xlsm and .xlsx. That skill is named `xlsx`, and its instructions sit at `excel-demo/agent/.claude/skills/xlsx/SKILL.md`.